Three partners opening a small bakery need a shared plan for ingredient costs, rent and wages. None of them wants to set up the tabs and formulas by hand, and all three expect to change the figures as supplier quotes arrive.

Claude Sheets fits this need. The Claude changelog lists it under the Artifacts feature of Claude and describes it this way: "Ask for a tracker, budget, or financial model, and Claude builds a working sheet that you, your team, and Claude can edit together."

One partner asks Claude for a budget in any chat. The result is a spreadsheet with tabs and formulas, and it stays editable afterward. The partner who asked, the other two partners and Claude can all keep working on it as the numbers change.